**Three files compared: who writes them and who may edit them in `litigation-legal`**

In the anthropics/claude-for-legal repository, the Litigation Counsel Plugin (`litigation-legal`) splits its `matters/` folder into a ledger, `_log.yaml`, and one `[slug]/` folder per matter for detail. A slug is the matter's short name. Each matter folder holds `matter.md` and `history.md`. Three commands write to these files, and each file has its own rule for hand edits.

| File | Commands that write it | Direct editing |
|---|---|---|
| `_log.yaml` | `/matter-intake`, `/matter-update`, `/matter-close` | Allowed, with the change reflected in the matter's `history.md` |
| `matter.md` | `/matter-intake` at intake; `/matter-close` appends | Allowed, for evolving theory and posture notes |
| `history.md` | `/matter-intake` seeds it; `/matter-update` and `/matter-close` append | Append-only in practice |

Read by command, the table shows that `/matter-intake` touches all three files: it writes to the ledger, writes the narrative and seeds the history. `/matter-close` also reaches all three, writing to the ledger and appending to both per-matter files. `/matter-update` is listed as a writer of the ledger and the history, but not of `matter.md`.

The editing rules differ in strictness. Counsel can edit `matter.md` directly as the theory or posture of a case develops. The ledger is editable too, on the condition that the affected matter's history reflects the change. `history.md` is the most restricted of the three, because its past entries are treated as record.